**Building a dashboard for Managed Agents. I want a green "agent active" light driven by session status. Good enough for async tools sessions?**

That light would sometimes be wrong. With async tools in Claude Managed Agents (beta), the agent makes its tool calls from short scripts that it writes. After a model refusal or an error, the agent can stop while those scripts stay open, and the open scripts can keep the session `running`. Your dashboard would show green for an agent that has stopped.

Treat `running` as the state of the session and look for stops separately. Read `session.error` events, and on idle events read `stop_details` as well as `stop_reason`, to catch a refusal or a failed turn.